**Which variables disappear when Claude Code scrubs subprocess environments? And will my pip index URL survive?**

With `CLAUDE_CODE_SUBPROCESS_ENV_SCRUB=1`, subprocesses such as Bash commands, hooks, and stdio MCP servers lose these example variables entirely:

- `ANTHROPIC_API_KEY` and `AWS_SECRET_ACCESS_KEY`
- `CLAUDE_CONFIG_DIR`
- `NPM_TOKEN` and `DB_PASSWORD`, whose names look like credentials
- a `DATABASE_URL` with a password in it, whose value looks like a credential

Your pip URL survives in trimmed form. When `PIP_INDEX_URL` or `NPM_CONFIG_REGISTRY` contains a password, Claude Code keeps the URL but deletes the username and password from it. This behavior applies from v2.1.251; of these variables, earlier versions removed only the two keys in the first bullet. If a subprocess needs one of the removed variables, leave the scrub unset.